**Code review: an agent token verifier ahead of a self-hosted Claude Managed Agents upgrade**

*Context:* An internal service verifies the agent tokens issued by self-hosted Claude Managed Agents. The deployment is moving up from release 0.17.0, and its identity provider is switching from an `http://` address to HTTPS. These comments apply to any upgrade from 0.17.0 or earlier.

**Deny list keyed on `sub`: blocking.** The new release formats the `sub` claim differently. Our deny entries hold old-format values, so they would stop matching and nothing would report it. Please key the list on `agent_id`. This service trusts more than one issuer, so the match should include `iss` as well.

**The one rule that can't move off `sub`.** Make it accept its current value and the new format together. New values end like this:

```
/issuers/<tenant>/agent/<agent-id>
```

The `<tenant>` part is normally `default`.

**Requiring `nbf`: too early.** Tokens from the new release carry an `nbf` claim, but the old release never sends one. Leave it optional until a rollback is off the table.

**Lifetime check.** The patch measures token lifetime starting at `nbf`. That claim is set 15 seconds earlier than `iat`, and the limit should be measured from `iat`.

**Rule on `actor_iss`: blocking.** This deny rule lists only the `http://` issuer URL. Add the HTTPS URL, because a missed deny rule silently stops applying after the move. The same addition is due in the other places that match the issuer's URL: our authorization service's rules and grants, rules on headers filled with `from: creator_issuer`, and rules on `principal.issuer` in short-lived token callback requests.